Onboarding for Enterprise Frontier Safeguards (EFS) stops at a customer's internal use when that customer serves Claude to customers of their own. The platform therefore needs to know where the line falls, so a customer who is eligible and wants EFS has to tell the platform which requests are internal. The onboarding steps don't give EFS to the downstream customers; a platform that wants to ask about EFS for them contacts its Anthropic account team.